**Q: All our admins are locked out of Claude, so we're emailing Support. They'll repair our SSO settings for us, won't they?**

The repair stays with your organization. When you contact Anthropic Support from an Owner's or Primary Owner's email address, Support verifies your ownership of the organization and helps you regain access. You then correct the single sign-on (SSO) configuration yourselves.

Take an expired SAML certificate on a Team or Enterprise plan as an example. After access is restored, an Owner opens claude.ai/admin-settings/organization, clicks "Manage SSO" in the **Authentication** section, clicks "Edit" under **Metadata configuration**, updates the certificate, saves, and clicks "Test sign-in". An OpenID Connect connection has no certificate, so there the expired client secret is replaced instead.